February 12, 2027, is the cutoff for a lenient period in verifying the beta Access Transparency log. Until that day, a self-maintained verifier should let through a checkpoint (a signed commitment to the log's entries) even when the newer of the two signatures is missing. Once that day arrives, a verifier able to check the newer algorithm should insist on it in addition to ECDSA. The signature under this rule is ML-DSA-65.